Claude Code's registry of added plugin marketplaces, stored at `~/.claude/plugins/known_marketplaces.json`, can break in two ways, and each has its own wording. If the file holds well-formed JSON whose contents fail the registry schema, plugin commands that need the registry report `Marketplace configuration file is corrupted`. If the file is present but unreadable, malformed or completely empty, they report `Failed to load marketplace configuration`. For an empty file, `claude plugin install` adds the detail `JSON Parse error: Unexpected EOF`.